A developer who wants a coding agent to prefer native browser APIs and modern standards over legacy patterns or dependencies that a project does not need has a plugin built for that purpose. Pointing the agent at the native, standards-based option is what Modern Web Guidance does, according to its listing in the Claude marketplace.